**I expected an authorization error when I sent Claude Fable 5.2 thinking blocks from our other account. The call succeeded. Bug?**

That is the intended behavior of preserved thinking, the Claude API feature that decides which earlier thinking blocks a model can use. Claude Fable 5.2's blocks are account-bound, as are those of Claude Mythos 5.2, Opus 5.6, Sonnet 5.6, Sonnet 5.5 and Haiku 5.5. If the sending account didn't produce the blocks and isn't linked to the one that did, the API drops them, charges nothing for them, and lets the request go through. So success here doesn't show that the reasoning was used. There is a second account-related cause as well: the API can drop blocks that come from an account that isn't in good standing.